Chloe cloned her team's repository into `~/work/shop` and found something odd. Claude Code asked for confirmation before `git push`, as the committed rules say, yet the rule that pre-approves npm scripts seemed to do nothing and the team's plugin marketplace was missing. She had already trusted `~/work`.

This is how Claude Code treats a committed `.claude/settings.json`. Allow rules, such as `Bash(npm run *)`, and `extraKnownMarketplaces` entries, which register a plugin marketplace, take effect only after each person trusts that folder itself. Trusting only a parent folder isn't enough. Deny and ask rules, such as an ask rule for `Bash(git push *)`, apply in every session, trusted or not.

The fix is for Chloe to trust `~/work/shop` itself. Her teammates each have to do the same for their own clones.